**Q: I teach, and I usually plan lessons by scribbling on a whiteboard until an explanation clicks. Can Claude take part in that kind of process?**

It can. Claude Academy calls this task "Bring your whiteboard lesson to life." You work through how to teach a concept while Claude sketches alongside you, and the visual streams in as part of the back-and-forth of the conversation.

Note the order of its uses. The sketch is first a thinking tool for your prep, which matches the role your whiteboard scribbles play now. It becomes a teaching tool if you take it further.